The founder of a six-person software shop handles the computers himself. His office connects straight to the internet, so when he adapts an example configuration for Claude Code, he skips the lines about routing traffic through a company gateway. Afterward the tool won't start.

Those lines cannot be left alone. In the HIPAA settings example from the anthropics/claude-code repository, `settings-hipaa.json` has four proxy variables that hold the placeholder address `proxy.example.internal:8080`. An unedited placeholder stops Claude Code from starting.

The README gives two ways forward. An organization with a proxy replaces `proxy.example.internal:8080` with its own proxy in all four variables. An organization without one, like the founder's, deletes those four lines along with the two `NO_PROXY` lines, six lines in total. Settings files must be valid JSON, so he checks the file again after deleting.